**Can I change the sample server API key live, with sessions running? And what will clients notice? Self-hosted Claude Managed Agents 0.17.0.**

Do it on the running release, but only while no session is running. The sample value `<pick-a-strong-server-api-key>` is publicly known, and when you upgrade from 0.17.0 or earlier, the new release won't start with it. The outline:

1. Stop clients and your own workers, then wait for sandboxes to save their memory store files.
2. Generate a key with `openssl rand -hex 32` and set it as `CMA_SERVER__API_KEY`.
3. Save the logs, since the restart erases them.
4. Restart the server.
5. Distribute the key, then start clients and workers.

After the restart, any client still sending the sample key receives a `401` error.